**Conversations in place of application updates**

Less time updating software and more time in conversation was the benefit claimed for a tool used by Anthropic's sales organization. In its builder's words, sales people could "get back to having meaningful conversations instead of going to update all these different applications." The speaker was Jared Sires, a go-to-market product manager at Anthropic, quoted in June 2026. He was talking about the Sales plugin, the package of skills and MCP connectors that he made for the sales team in Claude Cowork.